**The thinking budget isn't part of my prompt text, so surely editing it leaves the prompt cache alone? I'm on Claude Sonnet 4.6.**

It doesn't. Changing `budget_tokens` in extended thinking makes cached messages miss, and cached tools and system prompts can miss as well. A Claude Sonnet 4.6 conversation with a cache breakpoint in the first message shows it. The first request, with a 4,000-token budget, wrote 1,370 tokens to the cache and read none. The second kept 4,000, wrote nothing and read 1,370. The third raised the budget to 8,000, read 0 and wrote all 1,370 again. Hold `budget_tokens` steady through a conversation to keep your hits. Extended thinking is also deprecated on Claude Sonnet 4.6, which supports adaptive thinking and effort.